Managing what Zoom Rooms display and how they connect to calendars calls for APIs such as Add a digital signage URL, Add a digital signage image or video, Update Digital Signage library playlist published rooms and Update E911 digital signage, along with those for signage content items, folders and playlists. Background image library folders and content belong to the same group, as do Add a calendar resource to a calendar service, Delete a calendar resource, Delete a calendar service and Start calendar service sync process. The Zoom plugin's oauth skill lists all of them under the Zoom classic OAuth scope `room:write:admin`.